**I've looked at a lot of CRM integrations. Is it true that the Supersei connector for Claude has billing and organisation tools as well, beyond the usual lead handling?**

That is true. The tool list for the Supersei CRM connector in the Claude marketplace reaches past leads and tasks. Organisation tools include `create_organisation`, `change_organisation_plan` and `change_organisation_admin_email`. On the billing and commerce side, the list shows `create_billing_checkout`, `cancel_subscription`, `create_coupon` and `create_order`. A few others fall outside both groups: `add_product_feature`, `add_knowledge` and `add_ticket_comment`. The listing states that Claude acts with exactly the signed-in user's permissions, so it works within that user's Supersei role.